**Q: Which Claude API call changes the encryption key or storage bucket that a user profile uses on Google Cloud?**

Use the beta endpoint Update Google-Managed Data Controls:

```
POST /v1/user_profiles/{user_profile_id}/providers/google/data_controls
```

Put the user profile's ID, which starts with `uprof_`, in the `user_profile_id` path parameter. The endpoint covers two kinds of change. It can switch one of the profile's data controls on or off, and it can change the key or bucket assigned to a particular region. The two controls are `cmek`, for customer-managed encryption keys, and `storage`, for customer-owned storage buckets. These settings apply to Claude on Google Cloud's Agent Platform.